`allowedMcpServers`, Claude Code's allowlist of MCP servers, can go in any settings file: user (`~/.claude/settings.json`), project (`.claude/settings.json`), local (`.claude/settings.local.json`) or managed. For servers that users add, entries from every file merge into one allowlist unless `allowManagedMcpServersOnly` is set. To keep users from adding entries, deploy both `allowedMcpServers` and `allowManagedMcpServersOnly` in managed settings.